**Q: What's the difference between `audience` and `urls` when configuring agent identity in self-hosted Claude Managed Agents?**

An `audience` names one receiver of agent tokens, written as an `https://` URL. Its `urls` are the URL prefixes of the MCP servers that can receive a token for that audience. Each entry under `direct.audiences` pairs the two, inside the settings file's `agent_identity` section:

```yaml
agent_identity:
  issuer: https://agents.example.com
  key_file: /run/cma-server/agent-identity/signing-key.pem
  direct:
    audiences:
      - audience: https://mcp-gateway.example.com
        urls:
          - https://mcp-gateway.example.com
```

The `issuer` is the URL where you publish your public keys, and `key_file` is the path to the signing key. One more setting lives outside this section: list the receiver's hostname in `mcp.allowed_hostnames`.